In a language-practice chat app, learners can switch the tutor's persona mid-conversation, and the backend responds by rewriting the instructions at the top of the next Claude Messages API request. Under preserved thinking, that edit has a cost. A `thinking` block stays valid only while the `system` prompt, the `tools`, and the messages before it remain unchanged, so altering any of them invalidates it.

The `claude-api` skill in Claude Code can find and fix edits like this one. The developer opens the repository that builds the requests and runs:

```text
/claude-api preserved-thinking-migration
```

The skill works through five steps: Scope, Find, Measure, Fix, and Report. Its test requests and replays are real Messages API requests billed at the model's normal rates. It states the cost and asks for approval before sending them.